Raj is testing a signup form. He has been taking screenshots by hand and describing each result to Claude in Claude Desktop on third-party (3P), and he would rather have Claude try the form itself.

The built-in browser covers this. It is off by default, and once an admin turns it on, tasks and Code sessions show a **Browser** pane where users can open and sign in to any site. Claude can use the pane to open pages, read them, click, type, fill in forms, take screenshots, and run JavaScript on a page.

Where the session runs matters. Claude can't use the pane in an SSH remote session or in a Code session in Windows Subsystem for Linux (WSL). Raj usually works in WSL, so he starts this session outside it.